**`the certificate is signed by an authority this host does not trust`**

This mail error on a self-hosted Claude Managed Agents server concerns who signed the mail server's certificate. It shows in the server log and in the output of `check-mail`. One fix is to use a certificate from an authority that the Managed Agents server already trusts. The alternative is to configure that server to trust your own certificate authority. Restart the server once the change is made.